"AI Fluency for Creative Work" is a course on Claude Academy aimed at creators. It supplies analytical tools that a creator applies to their own practice in order to make informed, intentional decisions about using AI. The first of these tools is the Creative Value Lens, which gives a creator vocabulary for what their work is for. Learners start from no AI use and rely on the tools to decide whether and how AI belongs in their creative work.